**Reviewing a teammate's handler for paused server tool turns. What should I check for?**

A `pause_turn` stop reason means the Claude API paused its server-side tool loop, and a continued turn can pause again. Confirm that the code inspects `stop_reason` on every response, exits on any other value, caps its continuations, and appends each paused response to `messages` in order. Continuations carry new content only, so a missing earlier response loses that work and can return a 400. A Python SDK version:

```python
client = anthropic.Anthropic()
tools = [{"type": "web_search_20250305", "name": "web_search", "max_uses": 10}]
messages = [{"role": "user", "content": "Search for quantum computing breakthroughs in 2025"}]

for _ in range(5):  # cap chosen by your application
    response = client.messages.create(
        model="claude-opus-5-6", max_tokens=4096, messages=messages, tools=tools
    )
    if response.stop_reason != "pause_turn":
        break
    messages.append({"role": "assistant", "content": response.content})
```